A hotel's concierge kiosk wraps each guest request in a text block for Claude Managed Agents (beta). Its Java code has always spent a line declaring that the text block is, in fact, text, and the developer would like something shorter.

Java SDK v3, which targets Claude API version `2026-10-21`, makes that line unnecessary and removes the single-member enum behind it. The builder fills in the type, so the `.type(BetaManagedAgentsTextBlock.Type.TEXT)` call must be deleted. Because `BetaManagedAgentsTextBlock` then has just one required field, it also gains a factory method, `of`, that accepts that field directly. The same holds for any class left with a single required field.

```java
BetaManagedAgentsTextBlock viaBuilder = BetaManagedAgentsTextBlock.builder()
    .text("Hello Claude!")
    .build();

BetaManagedAgentsTextBlock viaFactory = BetaManagedAgentsTextBlock.of("Hello Claude!");
```

The JSON sent to the API is unchanged by the upgrade.